**Q: No errors in the runs, yet sessions that should have started overnight are absent. Where else do I look? This is a scheduled deployment on self-hosted Claude Managed Agents.**

Two causes leave no error behind. The first is server availability: if your servers were busy or down around the scheduled time, runs can be late or skipped. Compare the gap with any outage or heavy load that you had.

The second is authorization setup. Schedules don't run on a server that uses your own authorization service, so a scheduled deployment there won't start sessions. If the runs do show an error, the fix depends on whether the scheduled deployment is paused, archived or active.